**Q: Reviewing a colleague's latency table for Claude API message threads. It lists seconds only. Is a column missing?**

Yes: ask for a count of large requests. With a message thread working, each call after a conversation's first sends only its new messages. Failures can be silent, though, because an SDK helper may resend the whole conversation or drop the thread without any error reaching the code.

Request bytes expose this. Have your colleague record the size of each request, count the large ones that occur after a conversation's first call, and report that count beside every timing figure. Without it, a reader can't tell whether a disappointing number reflects a thread that worked or one that kept falling back to full uploads.